**An empty alerts result from the MCP weather server**

A US state with no current weather alerts gives the tutorial weather server for MCP (Model Context Protocol) nothing to report, and nothing needs fixing in that case. The server signals the situation with the text "No active alerts for [STATE]", where the state you queried takes the place of the placeholder. Although it can look like a failure, it is a normal result. Asking about another state, or waiting for a period of severe weather, is the way to get actual alerts back.